**My Claude script classifies support tickets fine in a notebook. How do I hook it up to our real helpdesk?**

Start with an architecture decision: how the Claude-based routing script fits into your overall ticket routing system. You have two options. In a push-based design, the support ticket system triggers your code by sending a webhook event to your routing service, and that service classifies the ticket's intent and routes it. In a pull-based design, your code fetches the latest tickets on a schedule and routes them when it fetches them. Both designs need the script wrapped in a service, and the APIs that your ticketing system provides determine which one you choose.